During a code review, a team lead at an events company reads a colleague's handler for incoming Zoom notices and wants to know which request headers the check depends on and what counts as a pass.

Two headers matter in the webhook verification pattern from the partner-built Zoom plugin's authentication guide, in Anthropic's knowledge-work-plugins repository. `x-zm-request-timestamp` supplies the timestamp that goes into the signed message, `v0:` followed by the timestamp, a colon and the JSON body. `x-zm-signature` carries the signature to be checked. The request is valid only when that header equals `v0=` followed by the hex digest of the message's HMAC-SHA256, where `signature` below holds that digest:

```javascript
const expected = `v0=${signature}`;
return req.headers['x-zm-signature'] === expected;
```

The lead should confirm that the colleague takes the timestamp from the header and compares against the prefixed value, since a bare digest would not equal the header.